EFS pricing is simple on Anthropic's side: Enterprise Frontier Safeguards, the beta Zero Data Retention offering for Claude's most capable models, carries no charge from Anthropic. Model behavior, API pricing, and rate limits are unchanged by it. The cost that remains is your storage, which your cloud provider bills in the usual way, with reads, writes, and data egress included.